**How to update a Claude Code mod for version 2.1.301**

A mod extends Claude Code with its own hooks and with interface elements that it draws. Version 2.1.301 (October 15, 2026) touched four things a mod author should revisit.

1. **Audit each `.catch` handler.** The release narrowed when a mod hook's `.catch` runs: only when that hook throws or times out. Events raised beneath the hook's own calls skip the hook, and its `.catch` is not consulted about them. Logic in `.catch` that was written for those nested events no longer gets called for them.

2. **Inspect what `$.env.set` resolves with.** Once the variable is set or unset, the result is `{}`. When the write is not made, the result is `{ deny }`, which says why. Look for `deny` before assuming that the environment changed.

3. **Use `rows` for longer text entry.** A mod's `Input` gained `rows`, which produces a text field of several lines in the terminal. Enter submits the field. For a new line, the person presses Shift+Enter or types a backslash before Enter.

4. **Size trees above the question dialog for each surface.** In VS Code, the desktop app and the mobile apps, a tree drawn above the question dialog became able to hold Markdown and up to 48 rows. The terminal kept its limit of 12 plain rows, so a 30-row Markdown tree suits those apps but exceeds what the terminal allows.